Priya builds the backend for a recipe-planning app with a remote MCP connector in Claude's directory. She wants returning users who log in with their Claude account to land in the same account every time, and she needs a stable value to look them up by.

Signing in with Claude, the beta option for remote connectors with a Verified listing, supplies that value. It runs on OpenID Connect and ends with `auth.claude.com` issuing a signed ID token that holds the details the person approved. One of them is the user identifier, the `sub` claim. For a given person, `sub` stays the same each time they sign in through Priya's OAuth app in the Claude Console. She stores it when she creates the account, and on later sign-ins her authorization server finds the account by `sub`. A different OAuth app would give the same person a different `sub`.